**skill-creator and "Skill authoring best practices"**

The skill-creator skill, found in Anthropic's public skills repository, can guide a user through the steps of creating an Agent Skill, a folder of instructions, scripts and resources built around a SKILL.md file. Those steps run from identifying a repeated task through writing SKILL.md, adding supporting files, installing and testing. A separate Anthropic guide, "Skill authoring best practices," covers what makes a skill work well.